`aws-external-anthropic:GetMemoryStore` opens three kinds of data to a principal on Claude Platform on AWS: the store's metadata, every memory in it, and the history of memory versions. The AWS IAM action covers GET requests on these paths:

```text
/v1/memory_stores/{id}
/v1/memory_stores/{id}/memories
/v1/memory_stores/{id}/memories/{id}
/v1/memory_stores/{id}/memory_versions
/v1/memory_stores/{id}/memory_versions/{id}
```

It is matched by the `Get*` wildcard found in three managed policies: `AnthropicReadOnlyAccess`, `AnthropicInferenceAccess` and `AnthropicLimitedAccess`.